While tidying her settings, Amara, a backend developer, renamed the identifier of a Claude Desktop SSH connection whose host comes from her team's provisioning command. Afterwards the connection had no host, as though it were new.

That follows from how `sshHostCommands` entries work. Desktop keeps a connection's host under the entry's `id`, so changing the `id` makes the connection start over with no host. The machines it created keep running, and Desktop can still connect to them.

When choosing an `id`, Amara should follow these rules:

- Use up to 64 characters, limited to ASCII letters, digits, `.`, `_` and `-`.
- Start with a letter or digit, as in `devbox`.
- Pick one that no other entry in `sshHostCommands` or `sshConfigs`, the other setting that adds SSH connections, already has.

The setting needs Claude Desktop v3.6556.0+ on macOS or Linux, or v4.16336.0+ on Windows, signed in with a Claude account.